**An executor that already calls the advisor at turn 4**

Say your measurements show that an executor model reliably makes its first advisor call around turn 4. A reminder at turn 2 could pull that call forward to a point where the executor has not yet gathered context, pushing out the better-timed one. With the Messages API's beta advisor tool, the rule is to measure the natural first-call turn N before adding a reminder, then schedule it later than N. In the Python nudge loop, the constant for this is `NUDGE_TURN`:

```python
NUDGE_TURN = 5  # greater than the measured N of 4
```